"Which port do I need to forward?" asks Dana, who looks after the network for a three-person design shop. A colleague plans to run agent jobs on the office server, and Dana assumes something outside must be able to call in to hand it work.

For the self-hosted Docker sandbox demo in Anthropic's claude-quickstarts repository, there is nothing to forward, because the demo exposes nothing to the internet. Work arrives the other way around. The host runs a poller, `ant beta:worker poll`, which long-polls the API: the server makes the request itself and waits for a session to claim from its self-hosted environment, a work queue. When it claims one, the poller's `--on-work` script starts a short-lived Docker container for that session.

Dana's colleague starts the poller from the demo directory with `./start.sh` and leaves it running.